**No need to discard old checkpoints when the signer changes**

Yesterday's saved checkpoint can still anchor today's append-only check even if a different key signed each one, because that proof is indifferent to the older checkpoint's signer. Archived copies also stay checkable: Anthropic leaves previous keys listed in the verifier key set. Both guarantees apply to a planned rotation of the signing key for the beta Access Transparency transparency log. One practical change affects `axt-verify` users, who pass retired-key archives with `--from-trusted` in place of `--from`.